Priya teaches high school chemistry and has come across a little-known flashcard tool that she thinks deserves a wider audience. She didn't build it, and she wonders whether she can still put it in front of people who follow new software.

She can, with the Product Hunt plugin for Claude. Its marketplace listing addresses two kinds of people: "Built something new? Found a tool the world needs to know about? Share it with the Product Hunt community." Priya belongs to the second group, and the maker of the flashcard tool would belong to the first.

The listing says how the sharing happens: "Create and manage launches and hunts right from your assistant." After selecting "Add to Claude" at claude.com/marketplace/plugins/product-hunt, Priya can create her post and manage it afterward from Claude.